A developer at a fitness-coaching app opens the company's newly connected storage bucket, expecting to find data from the past month of Claude traffic moved into it. None of the older data is there, and a bug report is half written.

This is expected. Enterprise Frontier Safeguards (EFS), in beta, is Zero Data Retention (ZDR) for eligible organizations, and it writes Sealed Safety Data to storage the customer owns. It applies from the time the configuration takes effect and not before. Traffic sent ahead of that point isn't covered, and data written earlier remains where it was written until it expires.

For the coaching app, last month's requests predate EFS, so their data stays in its original location for the rest of its lifetime. Messages API requests sent in the workspace after the setup takes effect are the ones EFS covers.